Months ago, a hotel group's IT manager marked mail forwarding as permitted in Claude's Microsoft 365 settings and forgot about it. An app update is scheduled for Friday, and he wants front-desk staff to keep confirming each forwarded message.

The old line matters. With the local Microsoft 365 connector, an `allow` set earlier for a send tool such as `outlook_forward_mail` takes effect when a device updates to Claude Desktop 18.57950.1 or later. If it names the tool exactly and comes from device management, a bootstrap server that device management names, or the Enterprise Admin Console, Claude then calls the tool in the Claude tab without asking.

To keep the approval on each call, he sets the tool to `ask` in the entry's `toolPolicy` before devices update:

```json
{
  "toolPolicy": {
    "outlook_forward_mail": "ask"
  }
}
```